"All the others changed. Why not this one?" A museum's systems developer switched the default for a whole collection of Claude plugins, and the exhibit-label plugin kept its old value. Months ago a script had written an organization-wide value onto that plugin alone.

In the Plugins API for Claude Enterprise organizations, a plugin that holds its own organization-wide installation setting (the rule for who can use it) stops inheriting from its marketplace, the collection it belongs to. Deleting that setting restores the link:

```
DELETE /v1/organizations/plugins/{plugin_id}/installation_settings/organization
```

Afterward the organization-owned plugin inherits its marketplace's default again, and `organization_installation_preference_inherited` becomes `true`. It also follows any later change to that default. Settings that belong to individual groups are unaffected, so the curators' own rule stays as it was. The call needs an Enterprise Admin API key with the `write:plugins` scope.